**`async_tools` and older `ant` versions**

`async_tools` is a field in a Managed Agents deployment's API response. Some versions of the Anthropic CLI older than 2.18.0 read that field as an edit. As a result, `ant apply`, the command that syncs resource files, can refuse a deployment that nobody has touched. The remedy is to update `ant` to 2.18.0 or later. The installed version can be checked with:

```sh
ant --version
```